**Whose Linear login does Claude use in a channel?**

A design lead named Tomás wants his team to ask Claude for Linear tickets from their shared channel. He assumes that Claude borrows the login of whoever is asking, so he starts drafting instructions for each designer to hand over access.

He can drop those instructions. The Linear connector in Claude Tag connects with Claude's own credential, not with a person's. A connector is the link that an admin sets up between Claude and a service, and for Linear its credential is a personal API key created from a dedicated Linear seat for Claude. The admin enters it in the **Claude's API key** field under **Organization settings > Claude Tag > Claude's connectors**. When a designer asks Claude to file a ticket in a channel where the connector is on, Claude reaches Linear with that key.